**Create client secret** is the button on a Sign in with Claude (beta) app's **Client authentication** tab in the Claude Console. A confidential client, the type for apps with a back end, uses it to get a secret. After clicking it, follow the prompts and copy the secret, because the Console displays it only once. Keep the value on your back end and out of your source code.